Priya, a backend developer at a ticketing startup, writes her Claude Code prompts like assembly instructions. She hunts down the file, the function and the line number herself before typing anything: "Open `userService.ts`, find the `validate` function, add a null check on line 42."

That legwork isn't needed. Claude Code can explore the codebase itself, so a prompt works better when it states the outcome: what Priya wants and why she wants it. Claude then works out where the change belongs. A stronger version of her request reads:

```text
Users with no email are crashing the validation step. Make it handle that gracefully and add a test.
```

This version names the symptom, the desired behavior and the test she expects, and it leaves the location to Claude. If Priya already knows the relevant file, she can still mention it with `@` followed by its path.